Ingrid, a site reliability engineer, has added a list of entries to her Claude Code plugin's config. Her script needs to act on each entry one at a time, and plain text matching only hands her the whole list as one string.

For complex YAML in a `.claude/plugin-name.local.md` file, the plugin-settings parsing guide in the plugin-dev toolkit (anthropics/claude-plugins-official) offers `yq`, installed with `brew install yq`. The script first extracts the frontmatter, the block between the `---` lines, and pipes it to `yq`. An expression like `yq '.enabled'` returns one field. For a list, `yq -o json '.list_field'` produces JSON, and `jq -r '.[]'` emits the items for a loop.

```bash
FRONTMATTER=$(sed -n '/^---$/,/^---$/{ /^---$/d; p; }' "$FILE")

ENABLED=$(echo "$FRONTMATTER" | yq '.enabled')
LIST=$(echo "$FRONTMATTER" | yq -o json '.list_field')

echo "$LIST" | jq -r '.[]' | while read -r item; do
  echo "Item: $item"
done
```